**Four misconceptions about sending PDFs to Claude, corrected**

**"PDF reading is a feature I must activate, on a model that supports it."** Every Claude model supports PDFs. The capability is always on in the Messages API and in Managed Agents, so no activation step exists for either.

**"PDF support is HIPAA eligible, so any delivery method qualifies."** The delivery method is the deciding factor. An inline PDF, one whose content travels within a Messages API request, is HIPAA eligible. The Files API lets a developer upload a document and later point to it by `file_id`, and a PDF that arrives that way falls outside HIPAA eligibility. The same document can be eligible by one route and ineligible by the other.

**"Zero data retention applies to PDFs without conditions."** PDF support is eligible for zero data retention, but restrictions apply to Covered Models. The endpoint named as applicable for PDF data handling eligibility is `/v1/messages`.

**"When my batch call returns, the answers are ready."** The Message Batches API, reached in the Anthropic Python SDK through `client.messages.batches.create`, processes its requests asynchronously. The call gives back a message batch object, and printing it, as in `print(message_batch)`, shows that object rather than Claude's analysis of each PDF. The application has to check how far the batch has progressed and fetch the results after processing ends.